An elevator maintenance contractor wants Claude to look up invoices from Slack, and the lead developer asks who actually puts the key on the request. With a credential stored in a Claude Tag Bundle, Claude Tag does. Claude runs a command such as `curl` to call `billing.example.com` over HTTPS. Claude Tag allows that request and adds the secret, or an access token that it obtains with the secret. The secret itself is not given to Claude.

One gap remains. Claude reads whatever the service sends back, so if the billing service repeats the secret in a response, Claude sees it. The developer should check what the service returns before relying on it. The credential is added through the Claude Tag API, a beta available to Claude Enterprise organizations only, and the Bundle must be attached to the channel.